**Which tools in the Fourthwall plugin for Claude deal with images and branding?**

The tool list on Fourthwall's Claude marketplace page includes two tools with "image" in the name and six with the `brand_` prefix. The image tools are `analyze-image` and `confirm-image-upload`, both written with hyphens. The brand tools use underscores and fall into two sets of three. One set is `brand_analyze`, `brand_analyze_start` and `brand_analyze_status`. The other is `brand_extract_assets`, `brand_extract_assets_start` and `brand_extract_assets_status`. Each set has a base name plus a `_start` and a `_status` variant. The Fourthwall plugin's marketplace page gives these tools by name, without individual descriptions.